After setting up a starting model for the legal department's group, Hannah, an Owner of a Claude Enterprise organization, got a message from a paralegal in that group: his new chats still opened on the company-wide model. A colleague in the same group saw the legal team's model.

The difference is each person's role. Custom roles on Claude Enterprise plans only affect members whose role is set to "Custom." Members with the User, Admin, or Owner role take their default model from the organization setting in Organization settings > Models, regardless of any custom role attached to their groups. The paralegal had the User role, so the legal team's custom role default never reached him. For him to start on that model, his role needs to be "Custom." Hannah, as an Owner, also gets the organization default.